# Reading an environment create call line by line (Python, Claude Managed Agents beta)

An environment defines where an agent's tools run and what they can reach. This Python call builds one for a support agent that reads a ticket, looks up the order, consults a help center and drafts a reply.

```python
environment = client.beta.environments.create(
    name="support-agent",
    config={
        "type": "cloud",
        "networking": {
            "type": "limited",
            "allowed_hosts": ["help.example.com"],
        },
    },
)
```

**`"type": "cloud"`** makes Anthropic the party that secures the sandbox. The alternative, a self-hosted sandbox, hands isolation and hardening to you and does not offer environment variable credentials. Compliance coverage and the retention of session history are the same under both.

**`"networking"`** belongs in every create request (C# and Go write `Networking`). Leave it out and the environment might be created as `unrestricted`.

**`"type": "limited"`** is the recommended mode, paired with no more hosts than the agent needs.

**`"allowed_hosts"`** has a single entry, the help center that the agent reads with `web_fetch`. A host on this list is open to sandbox code for any request, except Go's module services. If the agent used an MCP server that you operate or trust, that server's host would be listed too. The field is `allowedHosts` in Java and PHP and `AllowedHosts` in C# and Go.

Two absences are deliberate. The order lookup has no entry because your own application performs it. Attached resources have none because the files, memory stores and GitHub repositories you attach remain available to the agent whatever the list says.